**How to get only Claude's final answer from the tool runner in Python**

The tool runner (beta) in Anthropic's Python SDK executes the tools that Claude calls and feeds the results back until the exchange is finished. Many scripts have no use for the messages along the way. For those, build the runner and call `until_done()`.

1. Define your tools with the `@beta_tool` decorator. The code below assumes two such tools, `get_weather` and `calculate_sum`.
2. Create the runner with `client.beta.messages.tool_runner`, passing `model`, `max_tokens`, `tools` and `messages`.
3. Call `runner.until_done()`, which returns the final message.
4. Print the text blocks in that message's `content`.

```python
client = anthropic.Anthropic()

runner = client.beta.messages.tool_runner(
    model="claude-opus-5-6",
    max_tokens=1024,
    tools=[get_weather, calculate_sum],
    messages=[
        {
            "role": "user",
            "content": "What's the weather like in Paris? Also, what's 15 + 27?",
        }
    ],
)
final_message = runner.until_done()
for block in final_message.content:
    if block.type == "text":
        print(block.text)
```

The runner keeps going until a message from Claude has no tool use in it, or until `max_iterations` is reached if you supplied that optional limit.

When you do want the intermediate messages, iterate over the runner instead. It yields Claude's messages one at a time and still runs each requested tool and returns its result automatically. Iterating also lets you leave early, because a `break` ends the loop at whichever iteration you choose.